Scopes in Claude Tag, the three levels that Claude's settings can target (all of Slack, one workspace, one channel), inherit downward. A channel receives its workspace's settings and adds any settings of its own on top. A plugin added at the workspace level, for example, is part of what each channel in that workspace gets.